**`references/source-catalog.md` in `reg-feed-watcher`**

`references/source-catalog.md` is a file in the directory of the `reg-feed-watcher` skill, part of the regulatory-legal plugin in anthropics/claude-for-legal. It is a curated catalog of RSS, JSON and HTML sources in five categories: US federal, US state, EU/UK, international, and secondary/aggregator. The skill says to use it when configuring new sources or when the user's watchlist of regulators has coverage gaps.